**Q: I'm streaming events from a Claude Managed Agents session. Which thread am I looking at, and when do more appear?**

The session-level event stream is the primary thread, where the agent that the session runs reports its activity. A session thread is a context-isolated event stream with its own conversation history, and the additional ones come into being at runtime. When the agent delegates work to a subagent, a thread is spawned for it, which you can list and stream. A workflow run, meaning the background execution of a program the agent wrote to coordinate many agents, also creates threads that you can read. A session can hold at most 25 child threads at a time, idle ones included, though advisor threads and workflow run threads don't count. Managed Agents is in beta.